A shadow-run tests the winning Claude API cost configuration on live traffic before production is cut over to it. It comes after the keep-or-revert decisions for individual cost levers, which are made locally on eval evidence. While a shadow-run is active it roughly doubles production spend, so it needs its own approval, separate from the measurement budget for eval runs. The eval is not retired at cutover and should keep running afterward.